Only certain patent claims are licensed when someone contributes to Anthropic's k12-teacher-skills project: those the Contributor can license and that the Contribution necessarily infringes, either alone or combined with the Anthropic product (the Work) it was submitted to. For such claims, Anthropic and recipients of its distributed software may make, have made, use, offer to sell, sell, import and otherwise transfer the Work. The grant is perpetual, worldwide, non-exclusive, no-charge and royalty-free, and irrevocable apart from an exception stated alongside it. It appears as section 3, "Grant of Patent License", of the project's Individual Contributor License Agreement v2.2.